**How to create a service account and add it to a workspace with the Anthropic Go SDK**

These steps use the beta service `client.Beta.Organization.ServiceAccounts` in anthropic-sdk-go. Its methods are `New`, `Get`, `Update`, `List` and `Archive`, all under `/v1/organizations/service_accounts`, and it has a nested `Workspaces` service for workspace memberships. In the snippets, `ctx` is a `context.Context` and each params variable is a value you have already filled in.

1. Create the account. `New` takes `anthropic.BetaOrganizationServiceAccountNewParams` and sends POST /v1/organizations/service_accounts. The result is a `*anthropic.BetaServiceAccount`, the type that `Get`, `Update` and `Archive` also return.

```go
account, err := client.Beta.Organization.ServiceAccounts.New(ctx, newParams)
```

2. List the organization's service accounts. `List` takes `anthropic.BetaOrganizationServiceAccountListParams`, sends GET to the same path, and returns `*pagination.PageCursor[anthropic.BetaServiceAccount]`.

```go
accounts, err := client.Beta.Organization.ServiceAccounts.List(ctx, listParams)
```

3. Add the account to a workspace. Pass the service account ID as the string argument, followed by `anthropic.BetaOrganizationServiceAccountWorkspaceAddParams`. The request is POST /v1/organizations/service_accounts/{service_account_id}/workspaces, and it returns a `*anthropic.BetaServiceAccountWorkspaceMember`.

```go
member, err := client.Beta.Organization.ServiceAccounts.Workspaces.Add(ctx, serviceAccountID, addParams)
```

4. Check the account's memberships. `Workspaces.List` also takes the service account ID, with `anthropic.BetaOrganizationServiceAccountWorkspaceListParams`, and sends GET to the same `/workspaces` path.

```go
members, err := client.Beta.Organization.ServiceAccounts.Workspaces.List(ctx, serviceAccountID, wsListParams)
```

The value of `members` is a `*pagination.PageCursor[anthropic.BetaServiceAccountWorkspaceMember]`, so each item has the same member type that `Add` returned in step 3. Check `err` after every call before using the result.